**Q: I need streaming for a long Claude response in Python, but I only care about the finished result. How do I get the whole message at the end?**

In the Anthropic Python SDK, open `client.messages.stream(...)` as a context manager and call `stream.get_final_message()`, which returns the complete message. Then join the text from the content blocks whose `type` is `"text"`. Here `messages` is your list of messages for the request:

```python
from anthropic import Anthropic

client = Anthropic()
MODEL_NAME = "claude-sonnet-5-5"

with client.messages.stream(model=MODEL_NAME, max_tokens=32000, messages=messages) as stream:
    narration_response = stream.get_final_message()

completion = "".join(block.text for block in narration_response.content if block.type == "text")
```

Keeping the final message object also lets you inspect `narration_response.stop_reason` afterward. The Claude Cookbook uses this pattern for long slide deck narrations.